An application that talks to an OAuth-protected issue tracker over Model Context Protocol (MCP) has two chores of its own. First, it completes authorization and holds an access token ahead of any Messages API request. Second, it refreshes that token whenever a refresh is needed. Both jobs stay with the developer under Claude's MCP connector (beta), which accepts the finished token through `authorization_token` in the server's `mcp_servers` entry.